`truegradient-forecast-accuracy` is one of the five skills in the TrueGradient Planning Analysis plugin for Claude. It measures the accuracy, bias or error trend of TrueGradient forecasts over past months. Accuracy percentages are computed as 1 − WMAPE. The skill also covers whether the forecast systematically over-forecasts or under-forecasts.